A TypeScript developer maintains a dashboard that calls a weather tool over the Model Context Protocol (MCP). After moving to newer type definitions, a line that used to compile fails: `result.structuredContent?.temperature`.

The cause is SEP-2106, an MCP Standards Track proposal created on 2026-01-06 and now Final. It widened the type of `structuredContent`, the field that carries a tool result's structured data:

```typescript
// before: object only
structuredContent?: { [key: string]: unknown };

// under SEP-2106
structuredContent?: unknown;
```

The value may now be an array or a primitive as well as an object. TypeScript forbids property access on `unknown` without a narrowing guard, so the change is source-breaking for typed consumers even though the wire format is unchanged. The developer has to check that the value is a non-null, non-array object before reading `temperature`. The SEP records the design as accepted, and the current MCP specification is authoritative.